An open-source documentation project reviews hundreds of pages before each release, and its maintainer wants all of that bulk work done by one cheap, narrowly tooled reviewer agent. She restricted ordinary delegation to the reviewer and wondered whether the large parallel jobs were covered too.

They have their own settings. In Claude Managed Agents (beta), the `multiagent_20261001` block has a `subagents` member for the roster and a `workflows` member for dynamic workflows, the runs that handle work with many pieces. To keep runs on chosen workers, the coordinator (the delegating agent) needs both members configured. In Python:

```python
multiagent={
    "type": "multiagent_20261001",
    "subagents": {"type": "enabled", "predefined_agents": [reviewer.id],
                  "inline_agents": {"type": "disabled"}},
    "workflows": {"type": "enabled", "predefined_agents": [reviewer.id],
                  "inline_agents": {"type": "disabled"}},
}
```

Listing the reviewer in `workflows.predefined_agents` and disabling `inline_agents` (agents the coordinator defines itself) makes runs use the reviewer. She also adds a `system` prompt line on when to start a run and gives the session a budget.